**On an artifact invite role change in the Claude compliance activity feed, which field is the old level and which is the new? And can I tell whether the guest had already accepted?**

For a `claude_artifact_invite_role_updated` activity from `GET /v1/compliance/activities` in the Compliance API, `role` is the access level after the change, and the optional `previous_role` is the level before it. A change from commenter to reader includes these fields:

```json
{
  "type": "claude_artifact_invite_role_updated",
  "previous_role": "commenter",
  "role": "reader"
}
```

For acceptance, check `invitee_user_id`. It holds the tagged user ID of the account outside the organization that had accepted the invitation, and it is absent while the invitation is pending.